Conversation history grows as a multi-turn chat or agent loop continues, and an estimate built from one turn doesn't capture that growth. This is the usual explanation when projected Claude API spend and actual spend disagree. A support assistant sized from its opening message, for example, leaves out the history that accumulates in later turns. To catch the gap before ranking any savings, sanity-check the estimated baseline against whatever monthly bill the organization knows.